An event producer runs online quiz nights and wants a custom stage in place of Zoom's usual grid of faces, with a way to take the stage down when the round ends.

The zoom-apps-sdk skill in the partner-built Zoom plugin (in Anthropic's knowledge-work-plugins repository) points to the Layers API, the part of the Zoom Apps SDK that builds immersive video layouts and camera overlays. One call starts immersive mode, which replaces gallery view, and another exits it:

```javascript
// Start immersive mode - replaces gallery view
await zoomSdk.runRenderingContext({ view: 'immersive' });

// Exit immersive mode
await zoomSdk.closeRenderingContext();
```

His developer calls `runRenderingContext()` when the round begins and `closeRenderingContext()` when it is over. The skill also notes that `runRenderingContext` requires the `zoomapp:inmeeting` OAuth scope in Zoom Marketplace.